A journal referee receives a manuscript with a very general bound. Every line seems fine, yet the result looks too strong, and he wants a quick way to test it without reworking the whole argument.

Pattern 4 in the verifier patterns file of Anthropic's math-olympiad plugin (claude-plugins-official repository) is titled "Would it prove a famous open problem?" It is a mental check: specialize the claimed theorem to the most famous object in its class, such as ζ(s), the Ramsey number or the Collatz map, and ask whether the specialization settles a known open problem.

To run it, the referee finds the step where the argument relies on a generic property. He then asks whether ζ, or whichever object is the canonical hard instance, actually has that property. According to the file, "The gap is always where it doesn't."